**What `async_tools` adds to each model request**

The `async_tools` setting in Claude Managed Agents (beta) lets the agent keep working while its tool calls run from short scripts that it writes. With the setting enabled, the agent uses two tools that the server provides: one starts scripts, and the other waits. Both definitions count toward the input tokens of every model request. Script output is a second source of token cost, because each time a script gives output, the agent can read it in a new model request.